`"41280.000000"` is an example of a currency amount as the Claude Enterprise Analytics API returns it: a decimal string whose unit is cents. It represents $412.80 USD. To get dollars, parse the string as a decimal and divide by 100, as this Python code does:

```python
from decimal import Decimal

dollars = Decimal("41280.000000") / 100  # $412.80
```

Binary floating-point parsing should be avoided for values that might exceed several million dollars.